An archived Claude project can be brought back, and you finish the job by saying in the project conversation which work Claude should resume. Before that, find the project on the Projects page, since archiving removed it from the sidebar, open it, and click **Unarchive**. Projects, ongoing conversations where Claude starts a thread per task, are a public beta on Pro, Max, Ultra, Team, and Enterprise.